**Annotated payload: the `failed` result that closes an async tool call**

On the Claude Messages API, an async tool call is one that the application first answers with a `tool_result` whose `status` is `"running"` and answers again later with the outcome. The feature needs no beta header of its own. When the outcome will never be delivered, the application closes the call with a block like this one for a data export:

```json
{
  "type": "tool_result",
  "tool_use_id": "toolu_07",
  "content": "Job 58: 9,000 of 14,000 rows written. This tool call was stopped before it finished. Its outcome is unknown.",
  "status": "failed"
}
```

**`Job 58`** comes first. The opening of `content` identifies the work, and a job ID serves that purpose.

**`9,000 of 14,000 rows written`** is the middle part, which holds whatever output Claude hasn't been sent yet.

**The last two sentences** are the closing text: `This tool call was stopped before it finished. Its outcome is unknown.`

**`"status": "failed"`** is a statement to Claude that the call is over, and it has no effect on the export. Job 58 goes on writing rows until the application's own code stops it.

Placement depends on what follows the call's most recent result in `messages`. Where a response from Claude comes after that result, the `failed` block is added as a further result. Where no response follows, the `failed` block takes the place of the last result. Suppose that last result was a progress update, meaning a running result that carries partial output, such as `Job 58: 9,000 of 14,000 rows written, still running.` Overwriting it removes the only copy of that output from the conversation, so the row count has to be copied into the middle part of the new `content`.